`/less-permission-prompts` is a skill that arrived in Claude Code 2.1.111. It scans transcripts for common read-only tool calls, covering both Bash calls and MCP tool calls. From what it finds, the skill proposes a prioritized allowlist, a ranked list of calls to permit, intended for the `.claude/settings.json` file.

```
/less-permission-prompts
```